**My script compares `state` to the string "enabled" after calling the Claude API's compliance settings endpoint, and it never matches, even though we have the Compliance API on. What am I missing?**

The `state` field is an object, so a comparison against a plain string fails. In the response from `GET /v1/organizations/compliance_settings`, `state` takes one of two forms.

`ComplianceSettingsStateEnabled`:

```json
{"type": "enabled"}
```

`ComplianceSettingsStateDisabled`:

```json
{"type": "disabled"}
```

Compare `state.type` with `"enabled"` instead. Take care to read the nested `type` and not the top-level one, because the top-level `type` of the response is `"compliance_settings"` and says nothing about whether the Compliance API is on.